**Async compaction is first-party only, right? We'd lose it by moving off Anthropic's own API?**

That's mistaken. Background (async) compaction, which requests a conversation summary while the chat carries on with its full history, is offered in beta through the Messages API on each of these platforms:

- Claude API
- Amazon Bedrock
- Amazon Bedrock (bedrock-runtime)
- Claude Platform on AWS
- Claude Models on Google Cloud (Google managed)
- Microsoft Foundry, hosted on Anthropic
- Microsoft Foundry, hosted on Azure

What can change in a move is the model selection, since every platform has its own supported list. Claude Opus 4.6, for instance, is listed on the Claude API and on Claude Platform on AWS but not on Microsoft Foundry hosted on Azure. The required beta is `compact-2026-09-04`.